`ANTHROPIC_WORK_SECRET` is the environment variable from which a Claude Managed Agents self-hosted worker can read the per-session `secret` of its work item. Forwarding it into the sandbox is the fix when the worker logs `the work item carried no sessions token` and fails the work item. An in-process worker is one that polls the work queue and runs the work in a single process. If that kind of worker still logs the error, contact support.